The Agent Battle bot, a mineflayer Minecraft bot in anthropics/cwc-workshops, can be inspected and controlled with plain `curl` against its HTTP API on port 8088. The first command below fetches the bot's state and formats it with `jq`. The second posts a JSON body that names the `chat` action and passes the text "hello world".

```bash
curl -s localhost:8088/state | jq .

curl -s -XPOST localhost:8088/action \
  -H 'content-type: application/json' \
  -d '{"name":"chat","args":{"text":"hello world"}}'
```